A data team has five Premium seats on its Claude Team plan, all in use. Lucas is rotating off the heavy modeling work and Amara, who has a Standard seat, is taking it over. Each time the admin tries to move Amara up, a request to buy another seat appears.

The two can trade places at no extra seat purchase by using "No seat assigned," a tier option that temporarily takes a user off a seat without removing them from the organization. In Organization settings > Members, an Admin or above does this in order:

1. Change Lucas's seat tier to "No seat assigned," which frees one Premium seat.
2. Change Amara's seat tier to "Premium," so she occupies the freed seat.
3. Change Lucas's seat tier to "Standard."

Lucas can't use Claude between the first and third steps, while he has no seat.